**One terminal for `ant`, another for Compose**

A terminal prepared for the `ant` CLI points at your self-hosted Claude Managed Agents server, which makes it the wrong place for `docker compose up`. Compose would hand those variables to the server, and the server would call itself when it should call the Claude API. Keeping Compose commands in a separate terminal avoids this. An agent that runs the setup instead prefixes each Compose command with `env -u`:

```bash
env -u ANTHROPIC_BASE_URL -u ANTHROPIC_API_KEY -u ANTHROPIC_AUTH_TOKEN docker compose up --build -d
```